**Walkthrough: sorting one script's calls into CloudTrail event types**

A nightly script on Claude Platform on AWS authenticates with an API key, makes several calls, and the operator wants to know how AWS CloudTrail will classify each one. CloudTrail has two classes: Management events for control-plane operations, and Data events for high-volume, data-plane operations.

The script's policy contains `CallWithBearerToken`, the `aws-external-anthropic` permission for authenticating with an API key (bearer token) rather than AWS SigV4. That permission has no route, so the policy also grants an action for every call below.

| Call | IAM action | Event type |
| --- | --- | --- |
| `GET /v1/organizations/analytics/usage` | `ListAccountUsage` | Data |
| `GET /v1/organizations/analytics/cost` | `ListAccountCost` | Data |
| `POST /v1/messages` | `CreateInference` | Data |
| `GET /v1/organizations/workspaces` | `ListWorkspaces` | Management |

The first two rows belong to the Usage and Cost Analytics API. Both actions are account-scoped and need `Resource: "*"`, since a workspace ARN has no effect on them. Account scope does not make them Management events.

To classify any other call, check the Management list first. It holds workspace, external key, telemetry destination, compliance, and rate limit increase request actions, which are organization-scoped control-plane operations. It also holds vault and webhook actions, which are there because they hold secrets (vault credentials and webhook signing secrets) and benefit from default-on audit logging.

An action missing from that list is a Data event. This covers inference, batch, model, file, skill, user profile, and usage and cost actions, together with the Claude Managed Agents actions other than those for vaults and webhooks.